**What `allowedTools` does for skills in the Claude Agent SDK**

`allowedTools` in TypeScript, or `allowed_tools` in Python, is a list of tools that are pre-approved, so Claude uses them without stopping for approval. It is not a restriction on the tools left off the list. Skills, the capabilities defined in `SKILL.md` files, run with the session's tools, which is why this Claude Agent SDK option affects them. Claude Code ignores the option when an organization sets `allowManagedPermissionRulesOnly` in managed settings.